**Is the code in anthropics/claude-code-playground an official, supported Anthropic product? It's under the anthropics GitHub organization, so I assumed it was.**

It is not. The security policy in the repository's SECURITY.md file says plainly that anthropics/claude-code-playground "is not an official Anthropic product." The same policy describes the contents as sample code, demos and configuration examples, and says they are provided as-is, without support. The README agrees: it calls the repository a playground of things the Anthropic DevRel team found useful or fun, and warns that examples may break as Claude Code, the Claude API and the models change.